# Code Review: Moving from `computer_20251124` to `computer_toolset_20260801`

A pull request switches an application on the beta Claude Messages API (`POST /v1/messages`) from the single computer use tool to the computer toolset. The author changed the `type` string and dropped the display dimensions, and the application is meant to run without zoom:

```json
{
  "type": "computer_toolset_20260801",
  "name": "computer",
  "display_number": 1,
  "enable_zoom": false,
  "configs": {}
}
```

**Comment 1: remove `name`.** The single tool is named `"computer"`, but the toolset has no name. It is one `tools[]` entry that declares the entire computer tool family.

**Comment 2: remove `display_number` and `enable_zoom`.** Both are options of the single tool. A toolset entry is limited to three fields: `type`, `configs` and `cache_control`.

**Comment 3: move the zoom setting.** On `computer_20251124`, the optional boolean `enable_zoom` determines whether an action for taking a zoomed-in screenshot of the screen is enabled. The toolset handles zoom at `configs.zoom.enabled`. Zoom is on by default in the toolset, so deleting the old line without a replacement would leave it available.

**Comment 4: the empty `configs` changes nothing.** This field holds overrides for individual members of the family, keyed by member name, and it is sparse: a member whose key is missing keeps its defaults. Writing `{}`, writing `null` and leaving the field out all mean the same thing.

The corrected entry is shorter:

```json
{
  "type": "computer_toolset_20260801",
  "configs": {
    "zoom": {"enabled": false}
  }
}
```

Only `zoom` is listed, so the remaining members stay on their defaults.